Someone who wants audiobook suggestions inside Claude, and a chance to preview the titles, can ask for them by genre, mood, topic or any other idea. The connector that handles these requests is Audible, found in the Claude marketplace. Its tagline reads "Ask for audiobook recommendations & preview audiobooks," and both the recommendations and the previews come from Audible.